# Administrator's note: brand in, designs out in Claude Desktop on 3P

Admins of Claude Desktop on third-party (3P) manage two flows around the Design and Slides features: the brand material that Claude works from, and the designs that users send to other apps.

**Brand material.** A design system supplies Claude with colors, type, logos, and rules in a folder of plain files, for use in designs and slide decks. Devices need Claude Desktop 5.11492.0 or later. **Artifacts** has to be on, along with at least one of **Design** and **Slides**, and on versions before 6.6395.0 **Design** must be on.

To give the organization a design system, an admin sets it up as a plugin, which becomes available to all users whom the admin's settings reach. Updating it takes a newly published version and a changed commit in the settings. Separately, any user can add a design system in Settings on one computer. That copy serves only the person who added it, who updates it by choosing the folder again or by asking Claude. Someone with both kinds picks the one Claude uses.

**Outgoing designs.** In Claude Desktop 20.10192.0 or later, users can send a design to an app such as Canva, Gamma, or Miro. Once the user confirms, Claude receives the design as a file, in the neighboring chat or task or in a new task, and creates a copy using the connector's tools. The content therefore reaches both the organization's inference provider and the other app, and the admin's tool permissions for that connector govern every call.

Setting `artifactsConnectorsEnabled` to `false` stops this sending, and it also stops live artifacts from calling users' connectors. Users in a HIPAA-ready organization can't send designs either, which applies to organizations on the Enterprise Admin Console.